To keep the idle sessions that Suspend session deletion kept in Claude Desktop on third-party clouds, an admin begins with a value of 3,650 days, applied before 12 pm PT on December 17, 2026. Anthropic's instructions call for it in two kinds of places: the configuration that sets the retention periods, and every per-group policy that sets any one of them. All three periods need the value: `chatSessionRetentionDays`, `coworkSessionRetentionDays`, and `codeSessionRetentionDays`.